`advanced-tool-use-2025-11-20` is the Claude API beta that the Claude Cookbook's programmatic tool calling tutorial (November 24, 2025) enables. With the Anthropic Python SDK, the name goes in a list in the `betas` argument of `client.beta.messages.create`. The tutorial passes it even in its traditional tool calling baseline, the loop in which the application runs each tool that `claude-sonnet-4-6` requests and sends the output back.

```python
response = client.beta.messages.create(
    model="claude-sonnet-4-6",
    max_tokens=4000,
    tools=tools,
    messages=messages,
    betas=["advanced-tool-use-2025-11-20"],
)
```